Consider two chatbots on the Claude Messages API. The first looks up articles while the conversation is running, so it defines a custom tool and returns the articles from it; this is dynamic Retrieval-Augmented Generation. The second already holds its articles, fetched or cached earlier, and places them at the top level of the user message. Both wrap the articles in `search_result` blocks, and with citations enabled both get automatic citations from supported models like claude-sonnet-5. The top-level option is not accepted in Managed Agents.